A release manager asks her team's agent to deploy, then wants a release note drafted during the wait. The developer writes a test asserting that the draft always appears before the deploy finishes, and the test fails now and then.

With async tools in Claude Managed Agents (beta, header `managed-agents-2026-04-01`), a client can send a `user.message` while a tool call is open, and the agent can respond before the call's result arrives. One possible order, with status events omitted and `E1` as the ID of the call's event, is:

```text
agent.custom_tool_use      E1, deploy
user.message               "While that runs, draft the release note."
agent.message              the draft
user.custom_tool_result    E1
agent.message              the outcome of the deploy
```

Other orders are also correct. The test and the client shouldn't rely on the `agent.message` response coming before the call's result.